**I assumed Jotform's tools in Claude stop at forms and their responses. Is there really nothing for apps, QR codes or embedding?**

The tool set goes further than forms and submissions. Jotform's listing in the Claude marketplace names three tools with apps in the name: `create_app`, `edit_app` and `download_app_mobile_export`. It also includes `create_sign_document`, `generate_qr_code` and `get_embed_code`. These six appear in the listing by name alone, without explanations of their inputs or outputs, alongside form tools such as `create_form` and submission tools such as `list_submissions`.